**Q: I came across a repo called anthropics/claude-code-security-review. What is it, and should I set it up for my team?**

That repository holds Claude Code Security Reviewer, an AI-powered GitHub Action that checks the code changes in a pull request for security vulnerabilities. It runs Anthropic's Claude Code tool to do the analysis, which its README describes as context-aware, deep semantic security analysis of pull requests.

Before you adopt it, read the note at the top of that README: "We recommend using the [Claude Security plugin's GitHub Action] instead of this action." For a new setup, the README's own advice is therefore to choose the Claude Security plugin's GitHub Action rather than Claude Code Security Reviewer.